An IT administrator, Fatima, listed a plugin catalog in a Claude Code settings file so that it would be added at startup. The catalog never showed up, and since she hadn't typed an add command, she didn't know where to look for an explanation.

The place to look is the **Errors** tab in `/plugin`, the panel opened by typing `/plugin` inside a Claude Code session. Her settings file declared the catalog, known as a marketplace, under `extraKnownMarketplaces`, and its name was `constructor`. Claude Code reserves the member names that every JavaScript object has, such as `constructor`, `toString` and `valueOf`. The startup attempt fails just as a manual add does, and the tab shows `Claude Code reserves this name and cannot register a marketplace under it`. The marketplace's owner must change `name` in `marketplace.json`, and then the marketplace can be added again.